A hotel-booking backend retries every failed delivery of a tool result forever, and one worker has been stuck resending to a session that was archived. The reference custom tool loop for Claude Managed Agents (beta, TypeScript SDK 1.19.0 or later) sorts `Anthropic.APIError` failures by status:

```typescript
while (true) {
  try {
    await sessions.events.send(session.id, { events: [event] }, { signal });
    return;
  } catch (error) {
    if (signal.aborted || !(error instanceof Anthropic.APIError)) throw error;
    const status = error.status ?? 500;
    if (status === 401 || status === 403) throw error;
    if (status < 500 && ![408, 409, 429].includes(status)) return;
    await sleep(10_000, undefined, { signal });
  }
}
```

Here `sessions` is the client's `beta.sessions`, `signal` is an `AbortSignal`, and `sleep` is `setTimeout` from `node:timers/promises`. A 401 or 403 is thrown. Any 5xx, 408, 409 or 429 is retried after 10 seconds, as is a missing status, which counts as 500. Other statuses below 500 drop the event, because resending can't change that answer.